For customers whose sole approval is `org:billing_attribution`, a deprecated scope in the Claude Platform Linked billing beta, billing ends in either of two cases. The first is that the customer's connection to your app ends. The second is that you turn off operator-only authentication for the app. With that setting off, only customers' own access tokens can bill, and these customers have none: the operator service account, your back end's identity, is the only way to charge their Claude organization.